Whether a request to Claude Platform on AWS is signed or carries a bearer token follows from the credential source that the beta SDK client settles on. Explicit access and secret keys produce AWS SigV4 (Signature Version 4) signing, and so do a named `aws_profile` and the default AWS credential provider chain. An API key works differently. Supplied as the `api_key` argument in Python or read from `ANTHROPIC_AWS_API_KEY`, it results in an `Authorization: Bearer` header.